**Creating the environment and agent for the webhook-started sandbox demos**

A self-hosted environment and a demo agent must exist before the claude-quickstarts Vercel sandbox demo can be deployed. They are declared in `environments/webhook-demo.yaml` and `agents/webhook-demo.md`, inside `managed-agents/self-hosted-sandboxes/webhook-demo/`. Because five webhook-started providers use that same directory, the creation step happens a single time, no matter which provider is chosen. It displays a plan, waits for approval, creates the two resources and writes their IDs to `claude-lock.json`. The command that does it, run from that directory, is `ant apply .`.